**Which role do I need to ask for so I can switch on API tracing for Claude on Google Cloud, and where is it configured?**

Ask for `roles/claude.admin`. API tracing became available on Claude Models on Google Cloud (Anthropic managed) on December 15, 2026. With that role, you add an OpenTelemetry destination, which is the place where spans are sent. There are two ways to add it: in the Claude Console or with the Admin API. Once the destination exists, the API exports spans for your requests to it.

Confirm which offering you use before you file the request. Claude Models on Google Cloud comes in Anthropic managed and Google managed forms, and the December 15 release named the Anthropic managed one.